Seeing thinking ahead of nearly every reply is expected from Claude Fable 5.2 and Claude Mythos 5.2 when effort is `high` or above. Models differ in how frequently they skip reasoning and answer an easy query directly. Two factors push the amount of reasoning up: a higher effort level and a more complex query. The Claude API feature behind this per-request judgment is adaptive thinking, supported on Claude Mythos Preview and Claude 4.6 and later models.